**Starting a custom drag with Claude's browser toolset**

A custom drag in the Claude Messages API's browser toolset is built from a pair of tools, one that presses the left button and one that releases it. The pressing half holds the button down at a point in the viewport, supplied in its `target` field as a `BrowserCoordinateTarget` (pixels from the viewport's left and top edges). This tool is `left_mouse_down`, with input type `BrowserLeftMouseDownInput`, and its partner for the release is `left_mouse_up`.

```json
{
  "target": { "type": "coordinate", "x": 75, "y": 420 }
}
```